**MCP Inspector 1.x support status**

The 1.x line of the MCP Inspector, the Model Context Protocol developer tool, receives security fixes only. That limited support lasts until the line reaches end of life on January 1, 2027. The Inspector's published security notes, which cover the web backend, Docker, secret storage, stdio servers and the mcpdo daemon, describe v2.